**Does claude-code-base-action check whether the prompt or the checked-out code is safe before it runs Claude?**

It does not. The Claude Code Base Action is a thin wrapper: it installs Claude Code and runs it with whatever inputs you provide, and it enforces no trust boundaries on its own. Its README states the rule this way: "The caller is responsible for ensuring the working directory and prompt are trusted." The caller here is the workflow that invokes the action, so the job of deciding which prompt and which directory contents are trustworthy falls to you as its author. If the workflow processes untrusted input, such as issues, fork pull requests or external comments, use `anthropics/claude-code-action` instead.